**Q: First project with Claude, so bear with me. I'd like a numbered Mythos release to loop over my tools in a script. Where do I send the requests?**

The feature you want is programmatic tool calling: Claude writes code that calls your tools inside a code execution container. For Claude Mythos 5.2, Mythos 5.1, or Mythos 5, call the Messages API on any of three platforms: the Claude API, Claude Models on Google Cloud (Anthropic managed), or Microsoft Foundry (hosted on Anthropic). All three list all three of those models. Claude Platform on AWS offers the feature too, but it does not list these Mythos models for it. Include the code execution tool at version `code_execution_20260120` or later, since programmatic tool calling requires it.